**Q: We're planning a desktop app on Zoom's Electron Meeting SDK, and I assumed only obscure corners of the API were deprecated, so webinar features would be safe to build on. Correct?**

That assumption is mistaken, going by the Electron Meeting SDK troubleshooting notes in the Zoom plugin for Claude. The notes report that the crawled API reference marks deprecations in several areas, and webinar modules are among them, along with some setting-related modules.

The plugin's recommendation has two parts. Avoid taking new dependencies on deprecated modules. If legacy support is required, isolate those modules behind adapter interfaces, meaning a layer of your own code that the rest of the app calls, so that only the adapter touches the deprecated module directly.